MCP protocol version 2026-07-28 is what cloud session and Remote Control MCP connectors negotiate by default in Claude Code 2.1.299. The changelog attaches a condition to this: the change concerns installs that fetch no flags. A user on such an install who does not want the connectors to negotiate 2026-07-28 can decline the new behavior by setting `MCP_PROTOCOL_NEGOTIATION` to `legacy`.